A graduate student in pharmacology spends her afternoons switching between a chat with Claude and a separate browser tab where she looks up data on drug-like molecules. She wonders whether Claude could reach that kind of reference data itself.

The ChEMBL Connector addresses this. A connector, in this case, is an add-on that gives Claude access to an outside resource, and this one gives Claude access to the ChEMBL Database. That database is a manually curated resource of bioactive drug-like compounds, with quantitative binding and functional data against biological targets.

To find it, she goes to the Claude marketplace, where the connector is listed under the short name "ChEMBL" with the tagline "Access the ChEMBL Database". The listing is at https://claude.com/marketplace/plugins/chembl-connector, and it carries an "Add to Claude" link that opens in a new tab.